**The knowledge-wiki notebook's pre-build estimate**

The notebook of the knowledge-wiki quickstart in anthropics/claude-quickstarts, `distill_documents_into_knowledge_wiki.ipynb`, has a recorded run for only one document tier, the default `core`. When it is pointed at any other tier, or at a user's own folder of documents, it prints a list-price estimate before building the wiki on Claude Managed Agents. If that estimate is over the user's budget, the notebook stops.